`BetaManagedAgentsAutoPolicy::with()` takes no arguments in PHP SDK 1.0.0+ (earlier versions require a `type:` argument on most `::with()` calls) and yields the `auto` permission policy for a Claude Managed Agents agent. Under this policy a tool call can pause for approval, so the application needs code in its session event loop that answers the pause. That code sends `deny` when nobody is watching and never sends `allow` to every paused call.

```php
use Anthropic\Beta\Agents\BetaManagedAgentsAgentToolsetDefaultConfigParams;
use Anthropic\Beta\Agents\BetaManagedAgentsAutoPolicy;

$defaultConfig = BetaManagedAgentsAgentToolsetDefaultConfigParams::with(
    permissionPolicy: BetaManagedAgentsAutoPolicy::with(),
);
```